**Q: Which Claude models did Adalat AI pick, and how did they compare with the others it tested on legal summaries?**

After evaluating multiple models, the Indian legal-tech nonprofit Adalat AI selected Claude Sonnet 4.5 and Haiku 4.5. Co-founder and CTO Arghya Bhattacharya said: "Claude consistently produced summaries that were both faithful to the source and genuinely readable for non-lawyers." Of the competition he said: "Other models either oversimplified, losing critical nuance, or reproduced the complexity without making it accessible." Anthropic's case study adds a second point in favor of the selected models. Their disciplined reasoning, which it describes as staying within the document without speculating or providing legal advice, was noticeably stronger than that of the alternatives.